Scheduling a move off an older Claude model on Microsoft Foundry depends on finding the right date. In general, Foundry follows the dates on Anthropic's Model deprecations page, which also explains what Deprecated and Retired mean. A model can have a Foundry-specific date, though, and in that case the place to look is Deprecation history.